Lines in one request for quote often deserve different answers, so version 7 of the claude-for-manufacturing plugin's intake form contract added `partial` (some lines bid, some not) beside `bid` and `no_bid`. The inquiry-level value rolls up the per-line `line_recommendation` entries and never counts as a decision. Whenever it is filled in, the form must also carry `recommendation_reasoning` and `constraint_violations`, the latter listing constraint, requested value, plant capability, source and `is_hard_disqualifier` for each violation. The field holding that rolled-up value is `recommendation`.